A replacement of an OpenTelemetry destination fails in the Anthropic Terraform provider while its configuration still lists an archived workspace. The fix is to take that workspace's ID out of the configuration. Short of a replacement, an archived workspace that was listed earlier is allowed to remain, although one can't be newly added. This rule applies to `workspace_ids` in both `workspaces.include` and `workspaces.exclude` on `anthropic_beta_telemetry_destination`.